**Q: Can I test only the lowest and highest effort on a Claude model and draw a line between them? It would save a lot of eval spend.**

Interpolating is unsafe, because effort-versus-score curves don't reliably follow a line. Measured cases include a score curve with a knee, a bend that sampling only the endpoint effort levels cannot detect. The curves aren't always monotonic either: in one measured model family, medium effort beat high effort, so the better setting there sat below high.

The curve is also specific to each Claude model family. A shape you measured on the model you're migrating from can't be assumed for the one you're moving to, so measure on your own eval for each family you're considering.